**An unapproved NCR freezes everything in `root-cause-capa`, right? No work until the quality manager signs?**

Only the customer-facing part is frozen. The NCR (nonconformance report) contract in the claude-for-manufacturing plugin, in the GitHub repository anthropics/claude-plugins-official, gives each NCR an `approval_state` of `draft`, `approved` or `rejected`. When that value is anything other than `approved`, the `root-cause-capa` skill, which consumes the NCR, blocks for anything customer-facing, while the investigation itself may proceed as a draft. An approved record looks like the contract's made-up sample:

```yaml
approval_state: approved
approved_by: "Priya Raman, Quality Manager"
approved_at: 2026-09-07T16:05:00-04:00
```